**Q: A blog post mentioned a 10% surcharge on some Claude endpoints. Which ones, and does it hit me when I call Anthropic's API directly?**

That premium belongs to two partner-operated platforms: Amazon Bedrock and Claude Models on Google Cloud (Google managed). Starting with Claude Sonnet 4.5, Claude Haiku 4.5, and Claude Opus 4.5, their regional and multi-region endpoints are priced 10 percent above their global endpoints. A workload that costs $1,000 on a global endpoint would come to $1,100 on a regional or multi-region one.

Direct calls follow a different scheme. The first-party Claude API is global by default, and it has its own data residency options with their own pricing. If you use both kinds of access, estimate them separately.